**`403` for member-owned plugins and personal marketplaces**

Besides missing scopes, `403` in the Claude Enterprise Plugins API guards what belongs to individual members. A request is refused when its target is a member's plugin or personal marketplace and it tries to upload, change the served version, or set the default. Deletion is the exception: removing a member's plugin with `DELETE /v1/organizations/plugins/{plugin_id}` is allowed.